A warehouse supervisor receives a message on a chat app from a stranger. It offers Anthropic shares to "a select few," says the window closes on Friday, and asks for payment in cryptocurrency to hold his spot.

That one message contains four of the warning signs Anthropic lists for stock scams. The first is unsolicited contact offering Anthropic shares, whether by email, social media or messaging apps. The second is a claim of "exclusive" or "limited-time" access to Anthropic stock. The third is pressure to invest quickly. The fourth is a request for payment by cryptocurrency, wire transfer or another hard-to-trace method. Anthropic tells people to be especially cautious in each of these cases. An offer to accept a wire transfer instead of crypto would not remove the concern, since wires are on the same list.